**When I send a conversation back to Opus 5.5 with its thinking blocks included, does the API just accept them, or is something verified?**

Something is verified. Opus 5.5 is a preserved-thinking model, meaning each `thinking` block carries a `signature` recording the conversation that produced it: the top-level `system` prompt, the set of `tools`, and all messages before the block. When your transcript arrives, the Claude API recomputes that record from what you sent and requires it to match the one in each signature. If your integration changes nothing it has already sent, even indirectly, the records match and you never notice the check. It becomes visible only when earlier content differs from one request to the next.